Volunteers at a community radio station use a small Python tool that prints a Claude-written weather intro as it is generated. The developer wants a friendly notice when the API reports being overloaded partway through, without hiding other failures.

Mid-stream errors from the Claude API arrive as error events, which the Anthropic Python SDK (latest version) raises as `anthropic.APIStatusError`. The `try` has to cover both the `with` block and the loop over `stream.text_stream`:

```python
client = anthropic.Anthropic()

try:
    with client.messages.stream(
        model="claude-opus-5-6",
        max_tokens=1024,
        messages=[{"role": "user", "content": "Write a rainy-morning intro."}],
    ) as stream:
        for text in stream.text_stream:
            print(text, end="", flush=True)
except anthropic.APIStatusError as e:
    if e.type == "overloaded_error":
        print("\nOverloaded:", e.api_message)
    else:
        raise
```

The check uses `e.type` because an error event's HTTP status is the stream's 200 or is missing. The bare `raise` passes every other error on. The SDK doesn't retry a request whose stream has already started.